PDF support on Claude Platform, the feature that lets Claude analyze the text and visuals in PDF files, is eligible for zero data retention. That eligibility is qualified, because restrictions apply to the group of models called Covered Models. The endpoint to which this data handling status applies is `/v1/messages`.